# Two kinds of project ID in Claude Enterprise usage and cost reports

When the Usage and Cost Analytics API groups a report by claude.ai project, a beta capability for Claude Enterprise organizations with access to project tags, each row identifies its project with `claude_project_id`. The row carries no project name. Names come from a different API, the Claude Enterprise Analytics API, which accepts the same Analytics API key that produced the report.

The prefix of the ID decides which endpoint to call. An ID that begins with `claude_proj_`, such as `claude_proj_01KGp4eZNug9ri4kE35RSppq`, is looked up with Get Chat Project Usage. An ID that begins with `chan_` belongs to the new projects experience and is looked up with Get Project Usage. A report that holds both prefixes therefore needs both calls.

Neither endpoint promises its whole result in one response. Both are paged: the caller repeats the request with `page` set to the `next_page` value it last received and stops when `next_page` is `null`. The SDK and the `ant` CLI can do this paging automatically.

Once all pages are in, the join is a plain equality. Find the entry whose `project_id` equals the report row's `claude_project_id`, and take its `project_name`.

Two cases break the assumption that each row maps to one distinct, named project. First, either endpoint can leave a project without a name, so a lookup can succeed on the ID and still give nothing to display. Second, a project that was upgraded to the new projects experience can be listed under two IDs, which means that one project can occupy two rows of the report. Code that presents one line per project has to allow for both.